# Questions and answers: checks, breaks and dependencies in an anthropic-sdk-typescript PR

These answers come from the contributor rules in the CLAUDE.md of anthropics/anthropic-sdk-typescript.

**CI passed `detect-breaking-changes`. Is the change compatible?**
Not necessarily. Where CI runs that job, it misses most breaks in hand-written API, every changed default and every newly rejected input. The contributor calls those out.

**The job failed. Could another branch be the cause?**
If the PR targets a branch other than the one for the next release, and the job fails the same way there, that branch is the origin of the break.

**May I add an `instanceof` check?**
The rule "Parse, don't validate" assigns type checking to the type checker and allows a runtime check only where the code can't go on without knowing the type. An error code that must be a string to dispatch on is one such case. First find what real input reaches the check and whether the rest of the SDK checks the same value, then name both in the PR description. Being more idiomatic or more robust isn't a reason, and neither is a review bot's finding.

**Which checks fall outside that rule?**
There are four: a `null` check on an optional value, a value deciding a security or permission question, a tool runner parsing a model's tool input into the tool's declared type, and a read into an error body that may not be an object, where the read would otherwise throw.

**May I add a package?**
A new runtime dependency is avoided unless absolutely necessary. Users who don't use an optional integration don't get its dependency. If an optional dependency can be missing at runtime, the code needing it fails with an error that names the package to install.